**Design review tomorrow. Someone proposed Claude Opus 4.7 as our backup for when Claude Opus 5.6's safety classifiers say no. Any problem?**

Yes: Claude Opus 4.7 isn't a permitted fallback model. A request refused by Claude Opus 5.6 on the Messages API can be retried on exactly three models: `claude-opus-5-5`, `claude-opus-5`, and `claude-opus-4-8`. Pick your backup from those.

The review should also settle where the retry runs. Server-side fallback, which is in beta and limited to supported platforms, handles it on the API side. Client-side fallback keeps it in your application, using either the SDK middleware or retry code that you write yourself. Fallback credit, also in beta, applies to those same three permitted models.